Once a Benchling tenant has Benchling AI (Deep Research) and remote MCP enabled, and the customer has V3 API access including the AI Agents endpoint, two things remain before Claude can use Benchling data. Claude has to be connected, and the user has to authenticate with their Benchling login credentials. Nothing further is required to set up the Benchling connector.